**"Using Haiku as a sub-agent" in the Claude Cookbook**

"Using Haiku as a sub-agent" is a Claude Cookbook recipe by Alex Albert, published on March 13, 2024. It demonstrates in Python how to split financial report analysis between two models. Claude Haiku 5.5 runs as a set of sub-agents that pull relevant information out of Apple's 2023 earnings release PDFs. Claude Opus 5.5 serves as the orchestrator, the model that directs the sub-agents. It synthesizes a response to the user's question and creates a matplotlib graph to accompany that response.